**Zoom MCP is giving me `-32001 Access token is required`. What does it want?**

Most likely the token environment variable is missing or empty. That is the cause the Zoom plugin's zoom-mcp runbook gives for this error, and its fix has two parts: export `ZOOM_MCP_ACCESS_TOKEN`, then restart Claude Code.

```bash
export ZOOM_MCP_ACCESS_TOKEN="your_zoom_user_oauth_access_token"
```

Replace the placeholder with your Zoom user OAuth access token. You can confirm the variable holds a value with the runbook's own check, `echo "${ZOOM_MCP_ACCESS_TOKEN:+set}"`, where empty output means the token still has to be exported.